How do you assert that your Rust code handles a specific Claude reply? Anthropic's beta Rust SDK lets a test queue that reply on a mock and send a normal request through it. Run `cargo add anthropic --features test-util` to enable the Cargo feature, and `MockHttpClient` becomes available:

```rust
use anthropic::{
    transport::mock::MockHttpClient,
    types::messages::{Message, MessageCreateParams, MessageParam, Model},
};

#[tokio::main]
async fn main() -> anthropic::Result<()> {
    let api = MockHttpClient::new();
    api.push_message(Message::mock("Done."));

    let params = MessageCreateParams::builder()
        .model(Model::ClaudeOpus5_6)
        .max_tokens(1024)
        .messages([MessageParam::user("Hello, Claude")])
        .build();
    let message = api.client().messages().create(params).await?;

    assert_eq!(message.text(), "Done.");
    Ok(())
}
```